On a university help desk site, Zoom Virtual Agent loads on a web engineer's laptop at home but not on campus machines, and he suspects something between the page and the browser. The Zoom plugin's Virtual Agent 5-Minute Runbook, in Anthropic's anthropics/knowledge-work-plugins repository, covers this in its "Browser or WebView Readiness" step.

It says to verify that the CSP (Content Security Policy, the rules that tell a browser what a page may load and run) allows four things: the Zoom SDK script, websocket, media, and wasm execution. It also says to verify that no blocker or proxy is stripping `zcc-sdk.js`, which is the check that matches his suspicion. One more condition applies when Virtual Agent runs in a WebView, a browser view embedded inside an app: JavaScript must be enabled there.